**AI Fluency and diligence statements**

AI Fluency is an effort at Anthropic that helps professionals develop practical, responsible approaches to AI collaboration. One of its key components is writing AI diligence statements and taking full responsibility for AI's outputs. An AI diligence statement is a transparent acknowledgment of AI's role in your work, explaining what AI did, what you did, and how you verified the result. More AI Fluency material is available at Claude Academy.